**Building an agent without implementing its tools**

A developer who wants Claude to run tools itself, instead of receiving requests to implement them, is describing the feature that sets one product apart. With it, retries, context management, tool execution and orchestration are all taken off the application's hands, and the application code reads messages from a stream. That product is the Claude Agent SDK, whose Python and TypeScript versions expose the stream through the `query` function.